**Jobs too big to coordinate one turn at a time in Claude Code**

A 500-file migration, an audit of an entire codebase, research whose findings must be compared, and a plan written from multiple angles share a problem: a few subagents, Claude Code's delegated workers, aren't enough, or one pass won't do. Claude Code handles these by putting the plan in a script so that Claude isn't deciding it turn by turn. The script launches many subagents and checks their results against one another. That script is a dynamic workflow.